**`worktree.bgIsolation` (Claude Code setting)**

`worktree.bgIsolation` chooses how Claude Code's background sessions isolate their file edits. Under the default value, `"worktree"`, Claude Code blocks the `Edit` and `Write` tools under the session's current directory in the main checkout until the session calls the `EnterWorktree` tool. The other value is `"none"`. One exception holds for either value: a session that you moved to the background with `←` or `/background` edits files in place.

```json
{
  "worktree": {
    "bgIsolation": "worktree"
  }
}
```